`enableAllProjectMcpServers` is a Claude Code setting that the Claude Code Base Action (`anthropics/claude-code-base-action`) always sets to `true`. The action, which runs Claude Code within GitHub Actions workflows, does this itself, and its README gives the reason: to ensure MCP servers work correctly. The README states this as a note alongside the `settings` input, the input through which a workflow supplies its own Claude Code settings as a JSON file path or inline JSON.